**Q: I'm reading through how tres-tx-story sizes its SVG. Am I right that the gas arrow isn't counted when it works out the node centre?**

Yes. In the layout used by `tres-tx-story`, a skill in the TRES Finance plugin for Claude Code, `N` counts only the non-gas arrows (outflows plus inflows), and each takes 34px of vertical space. The node centre Y is 50 + (N × 34) / 2, so four arrows put it at 118. The gas arrow is placed separately and hangs 60px below the bottom of the left wallet circle. SVG height is node_centre_y + node_radius + 80, where the 80 covers the gas arrow, its label and padding. The height has a minimum of 230px.